**Q: My plan for getting recording resources over Zoom MCP is to list recordings first, pick one, and pass its identifier to a second tool. Is that the intended order?**

Yes, that matches the workflow in the `zoom-mcp` skill of the partner-built Zoom plugin for Claude. Call `recordings_list` with `userId: "me"` and a `from`/`to` date range, choose a recording target from the results, then call `get_recording_resource`.

```text
recordings_list
  userId: "me"
  from: "2026-03-01"
  to: "2026-03-06"
→ choose a recording target
→ get_recording_resource  meetingId: "MEETING_UUID_OR_RECORDING_ID"
```

The second tool's parameter is named `meetingId`, and in this workflow it holds either the meeting UUID or the recording ID.